Iterating over a list of Claude Enterprise spend limits can yield more rows than the number passed in the call, and that is expected. As the caller moves through the results, the SDK and the `ant` CLI request additional pages on their own. So in a Python SDK call to the Spend Limits API such as `client.beta.organization.spend_limits.effective.list(limit=20)`, the value of `limit` controls how large each page is rather than how many results arrive overall.